An online marketplace writes product descriptions overnight by submitting a large batch to the Claude API. One engineer copied a setting from the live chat code into a single request, and now nothing in the batch runs at all.

The copied setting was `fallbacks`, the parameter of server-side fallback, a beta feature (header `server-side-fallback-2026-07-01`) that retries a refused request on another model. Batch requests do not support that parameter. The rejection is not limited to the request that carries it: when any one request sets `fallbacks`, the whole batch fails with a 400 `invalid_request_error`:

```text
requests[{index}] (custom_id='{custom_id}'): The `fallbacks` parameter is not supported for batch requests.
```

Every request in the marketplace's batch therefore has to leave the field out, including the ones built from code shared with the chat feature.